Searching the Anthropic Terraform provider for a resource that creates a Claude Tag Bundle turns up nothing, and the same is true for connecting a Slack workspace. You can do both in claude.ai. What Terraform can do is attach a Bundle to a channel or workspace, by way of `anthropic_beta_claude_tag_bundle_target`. This applies to Claude Enterprise organizations, the only ones that can use the beta Claude Tag API.